**Does Anthropic have a session on picking between the 5.5 models and spending less?**

Yes. Anthropic offers an on-demand webinar titled "Building with the Claude 5.5 Family: Choosing the Right Model and Getting More from Every Token." It covers two connected problems: how to choose between Claude Opus 5.5 and Claude Sonnet 5.5 for a given piece of work, and how to lower cost per task, meaning what it costs to get one task done. The featured speakers are Lucas Gonzalez, a Research Product Manager at Anthropic, and Ben Lehrburger, a Member of Technical Staff in Applied AI at Anthropic. The research team presents first, and the Applied AI team follows with the practical material.